A platform engineer has a script that renames Workspaces in her company's Claude organization, and she wants to log what each one looks like after the change. The Claude API's beta Update Workspace endpoint, `POST /v1/organizations/workspaces/{workspace_id}`, already hands her that record. On success it returns a `BetaWorkspace` object.

The example 200 response carries `id` (prefixed `wrkspc_`), `type` with the value `"workspace"`, `name`, the timestamps `created_at` and `archived_at`, and `compartment_id`. It also has `data_residency`, `display_color`, `external_key_id`, `tags`, `user_profile_id` and `inference_data_privacy`. Her script can parse the body and write `id` and `name` into its log line. An excerpt of the response:

```json
{
  "id": "wrkspc_01AbCdEfGhJkLmNpQrStUvWx",
  "created_at": "2024-10-30T23:58:27.427722Z",
  "display_color": "#6C5BB9",
  "name": "Workspace Name",
  "type": "workspace"
}
```